**Quick one: Claude Opus 4.8 history into Claude Sonnet 5.5. Thinking kept? And Claude Opus 5.5 history?**

Kept for the first, dropped for the second. On the Claude API, Claude Sonnet 5.5 reads `thinking` blocks from Claude Sonnet 5, Claude Opus 4.8, Claude Haiku 4.5 and earlier models, and also from Claude Haiku 5.5. It does not read blocks from Claude Opus 5, Claude Opus 5.5, or any Claude Fable or Claude Mythos model. Moving onto Claude Sonnet 5.5 from an Opus 5-series, Fable or Mythos model means that the unreadable blocks are left out of the call as `model_binding_mismatch` drops. The request returns 200 in both `prefix_mismatch_behavior` modes, `"error"` and `"drop_block"`, because that setting concerns edited history.